**Reference table: the three chat quickstarts for Claude Managed Agents**

Each app below pairs Claude Managed Agents (beta) with a chat framework and is complete and runnable. All three live in the `anthropics/claude-quickstarts` repository. A session is a running agent instance, and events are the messages exchanged between the application and the agent.

| | Vercel's Chat SDK | assistant-ui | CopilotKit (AG-UI) |
| --- | --- | --- | --- |
| Folder | `managed-agents/chat-sdk` | `managed-agents/assistant-ui` | `managed-agents/copilot-kit-ag-ui` |
| Agent role | Research analyst | Spreadsheet analyst | Personal finance assistant |
| Use of sessions | One persistent session per conversation | Sessions are the thread list | One managed session per chat thread |
| Tool display | Live feed of tool calls | Tool cards | Interactive charts from custom tools |

The rows hide a few details that matter when reading the code.

In the Chat SDK app, the chat runs in a browser, and the feed of tool calls updates while the reply streams. The handler is portable: a different Chat SDK adapter puts it on Slack, Teams, Discord or WhatsApp.

The assistant-ui app is assembled from assistant-ui primitives. Its messages and its tool cards come from the same place, because one reducer converts the session event log into both.

For CopilotKit, the connecting piece is the AG-UI adapter for Claude Managed Agents. The adapter performs the mapping from chat thread to managed session and streams replies token by token. The charts appear inline in the conversation and are rendered by custom tools.

The word "adapter" appears twice with different meanings. A Chat SDK adapter determines which messaging surface the handler serves, whereas the AG-UI adapter links a CopilotKit chat's threads to managed sessions.